A DevOps engineer's pipeline messages a running Claude Code cloud session and then searches the printed text for the word "Sent" to decide whether the step passed. He wants something sturdier to parse.

Adding `--output-format json` gives a machine-readable result:

```bash
claude -p "Address the failing lint check" --cloud <session-id> --output-format json
```

A successful send returns `{ok, session_id, url}`. A failed send, for example to a session that is missing or archived, returns `{ok: false, session_id, error}`.

His script needs one more branch. Configuration errors, such as an unsupported provider or a disabled organization policy, go to stderr and produce no JSON, so the parser can't assume a JSON object always arrives. He also shouldn't switch to `--output-format stream-json`, which isn't supported together with `--cloud <session-id>`.